A type mismatch stops Tomasz, a student writing his first Kotlin chatbot. The tool schemas coming from his MCP (Model Context Protocol) server hold kotlinx.serialization `JsonObject` values, while the Anthropic SDK builder he is filling in expects a `JsonValue`. He has started copying keys across by hand.

The Kotlin MCP client tutorial, written for protocol version 2025-11-25 as supported by the latest stable Kotlin SDK, bridges the two types with a small extension function that goes through Jackson:

```kotlin
private fun JsonObject.toJsonValue(): JsonValue {
    val mapper = ObjectMapper()
    val node = mapper.readTree(this.toString())
    return JsonValue.fromJsonNode(node)
}
```

The function turns the object into a string, lets Jackson's `ObjectMapper` parse it into a tree node, and wraps that node with `JsonValue.fromJsonNode`. Tomasz can then write `tool.inputSchema.properties?.toJsonValue()` when he builds each tool's input schema. A client on this protocol version does not reach servers that accept only 2026-07-28.